Two numbers on Mei's screen disagree. Her online shop's sales report shows one result for last month's ads, while Google Display & Video 360 (DV360), where the ads ran, shows another. As the marketing analyst, she has to compare them before a finance meeting.

The `dv360-attribution-reconciliation` skill addresses this kind of comparison. It belongs to Display & Video 360 Skills - Automations.app, a plugin in the Claude marketplace that provides 12 AI agent skills for DV360. According to the plugin's listing, the skill reconciles DV360 performance with Floodlight, Campaign Manager 360, commerce or analytics reports. Mei's sales report is a commerce report, so her case is among those named, and the same skill would apply if the second set of figures came from Floodlight, Campaign Manager 360 or an analytics report.

She adds the plugin with the listing's "Add to Claude" link.